**Finding each job's file in a Zoom Team Chat sample**

Webhook handlers live in `routes/webhook.js`, and OAuth flows, when an app needs them, live in `routes/oauth.js`. Token management is in `utils/auth.js`, input validation in `utils/validation.js` and the Zoom API wrappers in `utils/zoom-api.js`. Database models go in `models/` and frontend templates in `views/`, both only if applicable. The top level holds the Express app `server.js`, along with `.env.example` and `package.json`. The Zoom plugin's Team Chat samples reference gives this arrangement as the common folder organization across Zoom's Team Chat sample apps.